**Onboarding memo: four duties that fall on our browser executor**

Welcome to the team. We give Claude the browser use tool through a `browser_toolset_20260801` entry in Messages API requests. Anthropic runs none of the browser actions, so our executor, the service that handles each call, owns the behavior below.

**URL handling.** You won't find back, forward, or reload members. Those arrive as `navigate` calls whose `url` is `"back"`, `"forward"`, or `"reload"`, so accept the keywords first. Treat an address without a scheme as `https://`. Load only `http` and `https`, and answer anything else, such as `file:` or `javascript:`, with an error result. Use a URL parser rather than a string prefix, since the API doesn't filter URLs for us.

**Size limits.** Cut `read_page` output at 50,000 characters and say in the text that it was capped. That note lets the model, `claude-sonnet-5-5` in our service, narrow the read with a smaller `depth` or a `ref` that scopes it to one element's subtree. Return at most 20 matches from `find`.

**Diagnostic bookkeeping.** `read_console` and `read_network` are incremental. Each call reports only what the tab gathered since the previous read, one entry per line. Console entries are log, warning, and error lines. Network entries give method, URL, status, MIME type, and timing. Neither member is offered to Claude until it is enabled.

**Held keys during clicks.** `left_click`, `right_click`, `middle_click`, `double_click`, and `triple_click` accept an optional `modifiers` chord such as `"shift"` or `"ctrl+shift"`, which stays held during the click. All five take a `Target`, meaning a coordinate or a referenced element. `hover` takes the same `Target`, has no `modifiers`, and must not click.